**Writing a wrapper around session creation for Claude Managed Agents. Which optional fields should it expose?**

Seven, on top of the required `agent` and `environment_id`: `async_tools`, `title`, `resources`, `initial_events`, `vault_ids`, `budget` and `metadata`. A CreateSession body that uses a few of them looks like this:

```json
{
  "agent": "agent_abc123",
  "environment_id": "env_abc123",
  "async_tools": { "type": "enabled" },
  "title": "Auth review",
  "initial_events": [
    { "type": "user.message", "content": [{ "type": "text", "text": "Review the auth module." }] }
  ]
}
```

`initial_events` sends up to 50 events at creation and starts the agent loop in the same call. It accepts only `user.message` and `user.define_outcome`, and validation is all-or-nothing. A `budget` can be changed or removed later but never added, so expose it at creation. Sessions are part of the beta that uses `anthropic-beta: managed-agents-2026-04-01`.